# Which ceiling does a bulk Claude job hit first?

Very small requests can reach a count of 100,000 while their combined size is still below 256 MB. Bulky requests can do the reverse and total 256 MB long before there are 100,000 of them. In either case the submission is full, because the earlier of the two ceilings decides. These are the limits on one Message Batch, the group of Messages requests sent together to Claude's Message Batches API.